**Q: A few of our participants may withdraw consent after randomization but before their first dose. Is there a population in the clinical-trial-protocol skill that leaves them out, and can it be the primary one?**

There is: the modified Intent-to-Treat (mITT) population. Anthropic's clinical-trial-protocol skill, in the anthropics/healthcare repository, defines mITT as all randomized participants who received at least one dose of study intervention. Participants who were randomized but never dosed are excluded, and consent withdrawal before dosing is the skill's own example of that case.

mITT may serve as the primary efficacy population if the protocol specifies it, or as a supportive efficacy analysis. Making it primary requires a justification, such as "Participants never dosed have no opportunity to benefit".